**Design note: accounting for AI adoption in a career plan built with Claude**

*Problem.* A career plan drawn up from job postings should also reflect how AI is already reshaping the target field.

*Data.* The Anthropic Economic Index shows patterns of AI adoption across hundreds of occupations. Its job explorer lets you look up a target occupation and see which of two uses describes it. Augmentation means that people collaborate with AI as a thinking partner. Automation means that they delegate routine work to it entirely.

*Consequence for skills.* Claude Academy's career planning guide ties each pattern to a different need. Where augmentation is heavy, a role calls for strong judgment and creative direction. Where the work centers on automation, it demands technical fluency in managing AI systems. After checking the job explorer, ask Claude which skills will matter most as AI transforms the field.

*Handling change.* What you learn may shift your priorities or point you to a role you had not considered. An existing plan does not need to be rebuilt in that case. Give Claude the new job posting and ask it to update the plan; Claude analyzes the posting, adapts the content to the changed circumstances and keeps the structure as it was.

*Continuity.* Holding these conversations inside a Claude Project lets the Memory feature contribute. Memory allows Claude to learn from conversations within the Project, retaining things like your target roles, career priorities and preferences, so a later discussion can pick up from the earlier ones.